**On-call handoff: Claude Enterprise MCP tunnel on three Docker Compose hosts**

**State at shift change.** On each host I ran the following in the deployment directory, where the server certificate is `data/tls.crt`:

```bash
sudo openssl x509 -in data/tls.crt -noout -enddate
```

| Host | Role | Days left |
| --- | --- | --- |
| A | First host | 70 |
| B | Added host | 70 |
| C | Added host | 12 |

**Open item: host C.** Only the first host renews, on the daily schedule from setup. Added hosts receive a new certificate only when someone copies it over. B has A's date and C doesn't, so please copy A's current certificate to C.

**Reading host A.** When renewal works, the date stays about 30 days away or more, and anything closer or in the past means the certificate expired or didn't renew. Seventy days isn't proof by itself, so check A again once that date is under 30 days away.

**Why claude.ai showed nothing.** The tunnel's page warns 30 days before the last valid connect token or certificate authority (CA) expires. That warning never covers the server certificate, so C's problem is invisible there. It also stays silent while another install's token or CA lasts longer, and it comes too late for the **Your own CA** certificate option, where the CA must be replaced more than 90 days early. Keep our own reminders active.

**Priority override.** If anyone reports that a tunnel credential leaked during your shift, respond to the leak before anything else, including host C. The same order applies to a research preview tunnel.